Siobhan wants her Claude Code prompts checked against British English, so she pointed the setting at the full path of a dictionary file on her disk. The underlines didn't change. Typing "British English" as the value made no difference either.

The `language` field of Claude Code's `spellcheck` setting expects a plain dictionary name, written in the form her checker (aspell, hunspell, or ispell) uses. A value that is anything else, such as a path or a name with spaces, is ignored, and the checker falls back to its default dictionary. That explains both failed attempts.

The fix is a name like `en_GB`, placed next to `enabled`:

```json
{
  "spellcheck": { "enabled": true, "language": "en_GB" }
}
```

Her checker must have that dictionary. If it doesn't, she installs it or names one she has.